After a product update reworded one tool description, a student's week-long conversation with a music theory coach on Claude Mythos 5.2 began returning 400 errors. The developer's first idea is to wipe the chat and start over.

The conversation can be saved. The error comes from the prefix check: the changed `tools` no longer match what preceded the stored thinking blocks. With the beta header `thinking-binding-controls-2026-08-01`, set `thinking.block_binding.prefix_mismatch_behavior` to `"drop_block"`. The Claude API then removes the invalid blocks and the request succeeds.

```json
{
  "thinking": {
    "type": "adaptive",
    "block_binding": {"prefix_mismatch_behavior": "drop_block"}
  }
}
```

The dropped blocks aren't billed, yet dropping them can still cost more. Send the value on this conversation's later requests to recover it, and don't apply it to all conversations as a way to hide errors.